**Why spend and rate limits vary between Claude API organizations**

How much an organization may spend on the Claude API and how quickly it may send requests and tokens are not the same for everyone. Both sets of limits are tied to the level the organization is in, and every level has its own values for each. That level is the usage tier. When an organization moves to another usage tier, different spend limits and different rate limits apply.